Every time a new AI model is announced, a genomics researcher reads the published scores, asks it a couple of improvised questions, and comes away unsure whether anything has changed for her. Her informal tests differ each time, so she cannot compare one release with the next.

New models come out often, and their public scores say little about an individual's own work. "Set benchmarks for the progress that matters to you," a section of the Claude Academy course AI Fluency for Scientists (beta), supplies a repeatable way to measure whether AI is getting better at the tasks she cares about. It also has her decide in advance what she will do when it does improve. She ends the section with her own benchmark, so that when a model is released she can tell in minutes whether it is better at her work.